**Q: I've been asked to roll out Salesforce in Claude. Who does what, and in what order?**

Setup for the Salesforce in Claude plugin (beta, all paid Claude plans, Salesforce-approved organizations only) takes three steps in sequence:

1. **A Salesforce admin requests access.** They fill out the form through AgentExchange and complete the setup instructions from the acceptance email.
2. **A Claude admin enables the plugin.** Someone with Primary Owner or Owner access to the Claude organization chooses an installation preference and connects the Salesforce MCP connector.
3. **Members activate it.** People in the organization can turn on and use the plugin.

The order matters: step 2 comes after step 1 is complete, and members can only activate the plugin once both earlier steps are done.